**Q: I edit a site full of long tutorials and I'm pretty new to analytics. Microsoft Clarity shows me numbers about how people read our articles, but I don't know what to make of them. Can Claude help with that?**

Look at the `clarity-content-insight-depth` skill in Clarity Insights Skills - Automations.app, a plugin listed on the Claude marketplace. It works from Clarity's aggregate Content Insights and interprets three things: reading metrics for articles and other content, headline abandonment, and browsing patterns. The purpose stated in the listing is to improve educational or editorial pages, which is the category your tutorials fall into. It is one of 17 Microsoft Clarity skills that the plugin bundles.